**`rating` and the page label: two exceptions**

`rating` in the Claude Compliance API Security posture response generally matches the label on the Security posture page, with two exceptions. A control whose `status` is `attestation_not_enabled` is rated `not_attested`, yet the page lists it as Descriptive. A control whose `status` is `failed` appears as Passed on the page when it is an automatic control with a failing check and a Completed attestation in effect; the API still rates it `failed`.